Field technicians at a solar installer want to upload inspection photos for an agent to review, yet file uploads don't work on the company's new self-hosted Claude Managed Agents deployment, which spans three hosts.

The Files API stays off until `files.store.backend` tells the server where to keep file contents. The setting has no default, and its environment variable is `CMA_FILES__STORE__BACKEND`. Four values are accepted:

- `azure`, `gcs` and `s3`, each of which needs `store.backend: postgres`
- `directory`, which is meant for servers on one host

Three hosts rule out `directory` for this installer. The team picks the cloud backend that matches its storage, confirms that the servers run with `store.backend: postgres`, and adds that backend's own settings, such as the bucket name for `gcs`. After the YAML settings file is edited, the servers need a restart.